**Creating an encryption key for MCP Inspector secrets**

To stop the MCP Inspector container from writing `secrets.json` to its volume in plaintext, give it a key. That key belongs in a file that nobody else can read, located away from any repository, the volume and the volume's backups. Moderate risk remains for secrets kept on disk even after they are encrypted. The following commands create the directory and write the key to `~/.config/mcp-inspector/secret-key`:

```bash
mkdir -p ~/.config/mcp-inspector
(umask 077 && openssl rand -base64 32 > ~/.config/mcp-inspector/secret-key)
```